**Why Parcha chose Claude, and what it built**

Errors in compliance software have regulatory consequences, and this shaped the technology choice at Parcha, a company that supplies AI-based customer due diligence to banks and fintechs. Anthropic's customer case study reports that Parcha's team chose Claude specifically for extended reasoning capabilities and reliability, which the study treats as critical factors in such applications. The team had been building with Claude models for two years when it selected the Claude Agent SDK, and it based the decision on proven results and deep familiarity. CTO Miguel Rios Berrios described the track record this way: "Our bank-grade compliant tools are built and certified using Claude models, passing some of the most challenging model governance evaluations in the industry."

The choice changed how Parcha's engineers spent their time. The team said that earlier a significant part of its energy had gone into handling edge cases and building rigid workflows. Those workflows solved the problem for most current customers but were very hard to generalize to more use cases. After the Agent SDK became a key component of Parcha's agentic engine, the engineers turned to tools and large language model (LLM) applications that solve real problems while strengthening regulatory programs.

Parcha also built a service that extends Agent SDK functionality to any fintech standard operating procedure. The case study credits the system with monitoring transactions across multiple dimensions and evaluating counterparties through complex decision trees. It also says the system analyzes businesses and individuals in depth with bank-grade accuracy and copes with varying compliance requirements without a rebuild of core systems.